A game studio's tools programmer uses Claude Code through Amazon Bedrock. Since updating, he notices that after a stream fails, the next request can sit for many minutes and isn't retried as often as before. He prefers the earlier behavior.

Claude Code 2.1.354 changed this. Bedrock requests made with betas off, or made after a failed stream, wait up to 15 minutes and retry less. The change doesn't apply when the environment variable `CLAUDE_CODE_RETRY_WATCHDOG` is set.

To undo the change, he sets this environment variable:

```bash
CLAUDE_STREAM_IDLE_TIMEOUT_MS=300000
```

The longer wait covers two cases on Bedrock, so a teammate who runs with betas off would see it even without a failed stream, and the same variable undoes it for her.